**Can Claude look at my earlier conversations?**

*In Claude Desktop on 3P, can I ask Claude in a chat to find something we discussed last week?*

Yes, in Claude Desktop on third-party (3P) version 19.56994.0 or later. Claude in Chat can search and read your other chats and tasks on the device, unless you or your administrator turns that off. It doesn't ask first, the search doesn't reach Code sessions, and what Claude reads becomes part of the conversation, which goes to your inference provider. Before 19.56994.0, Claude has only the list of tasks.

An administrator turns off the search and the task list by adding these names to `disabledBuiltinTools`. The second name also removes project chats.

```json
[
  "mcp__session_info__list_sessions",
  "mcp__session_info__read_transcript"
]
```